# Design note: getting the right information to Claude at the right time

An agent acts on what it has been told, and conditions change while it works. Four changes in Claude Code 2.1.359 (January 5, 2027) each supplied a piece of information that had been late or missing.

*New user input during subagent work.* In auto mode, a safety check reviews the actions of subagents, which are agents that Claude starts for part of a job. On third-party providers, the release widened what the check reads. When Claude sends a message to a subagent that is still running, the check also takes in what the user typed after that subagent started.

*Pull request results.* A cloud session in Claude Code on the web that watches a GitHub pull request could wait as long as three minutes to learn that the checks passed. After the change, Claude usually heard within seconds.

*Channel memory in Slack.* Claude Tag, which brings Claude into Slack, keeps a memory for a channel. In an ongoing thread, notes in that memory may be edited or removed. The release arranged for Claude often to be told to reread the memory when it changes, so that it is less likely to follow outdated or removed notes. The reread isn't guaranteed, and the notice sometimes comes after a delay.

*A side effect of sandboxed Bazel.* On macOS, a Bazel server started by Claude inside the sandbox keeps the user's own builds offline as long as it stays up. The remedy in 2.1.359 was an instruction: Claude is told to shut down the server that it starts.